An error in group sync can take admin access away from a Claude Enterprise team, leaving it unable to reach the very settings needed for a repair. To prevent this, two or more members should hold the Owner role ahead of any single sign-on configuration. Where no role mappings from the identity provider are in use, the role goes to each person by name, so that it doesn't depend on group membership. This must-do prerequisite is the organization's lockout insurance.